Deciding whether a contact is a Champion, Economic Buyer, Technical Evaluator, End User or Gatekeeper depends on what Common Room returns. A Spark persona on the contact takes priority. If none exists, title and activity are the basis for an inference, and Claude has to state openly that the role was inferred. This role-mapping step is part of the buying-committee workflow in the Common Room plugin's account-research skill, published in Anthropic's knowledge-work-plugins repository.